**Q: My TinyFish setup for Claude isn't connecting and I can't tell whether it's the login or the config. Does the plugin have anything for troubleshooting itself?**

It does. The TinyFish plugin in the Claude marketplace includes a component named `doctor`, whose job is to diagnose and repair a TinyFish setup. It covers three areas: MCP (Model Context Protocol) registration, auth and connectivity. An unclear failure like yours, which could be either an authentication problem or a configuration problem, falls within that scope. For the config checks, the plugin's `doctor` runs the doctor that belongs to the TinyFish CLI, TinyFish's command-line tool. The same word therefore names two things: the plugin component, and the CLI's own doctor that the component runs.